# Design note: state in a multi-turn analysis feature

**Goal.** Users ask a series of questions about one dataset, and each question becomes a Claude API request to `claude-opus-5-6` with the code execution tool. Later questions should build on earlier work.

**What the tool provides.** Declaring the tool gives Claude shell access through Bash commands and the ability to create, view and edit files. Any mix of the two can occur in one request. Python ships in the container, so the usual pattern is that Claude authors a script through the file operations sub-tool and executes it from Bash.

**Container lifetime.** A request that passes no container ID starts in a new container. Our service therefore saves the `id` of the `container` object returned at the top level of the first response, and passes it back on each follow-up.

**Interpreter state.** Keeping Python variable bindings alive between requests has stricter conditions than reusing the container. Three things must hold together:

1. The tool version is `code_execution_20260120` or later.
2. Programmatic tool calling is in use, in which code running in the sandbox calls the request's other tools.
3. The requests reuse the same container.

The earliest current version, `code_execution_20250825`, covers Bash and file operations only. Claude Haiku 4.5 accepts the newer tool types, but neither programmatic tool calling nor REPL state persistence is available on it, so those versions act like `code_execution_20250825` on that model.

**Decision.** The tool entry is `{"type": "code_execution_20260120", "name": "code_execution"}`, which needs no beta header. Analyses are scoped to the pre-installed libraries, since the sandboxed container cannot reach the internet to install others.